Before committing an application to a specific Claude model, say Claude Opus 4.8 or Claude Haiku 5.5, a developer may want to read the in-depth document written about it. That document is called a system card or, for Claude 2 and Claude 3, a model card. Links to these documents are gathered at https://platform.claude.com/docs/en/resources/overview, which is the Claude Platform docs page titled "Model cards".